Networks and the assets tied to a network are the subject of two tools available to Claude for the Gemini digital-asset exchange. Their exact names are `gemini_get_assets_for_network` and `gemini_get_network`. They ship together with market-data, prediction-market and account tools in the Gemini MCP plugin, which can be added to Claude from the marketplace on claude.com.